**What goes in the result for `switch_tab`? Text like "switched" plus a screenshot?**

Neither. In Claude's browser use tool (`browser_toolset_20260801`), the four tab-management members, `new_tab`, `switch_tab`, `close_tab`, and `list_tabs`, each return exactly one `browser_state` block, the block your executor uses to report tab state such as titles and URLs. No text and no image may accompany it.

Every other member is more flexible: its result holds text or an image and can add a `browser_state` block alongside. Suppose Claude types a search query and calls `key` with `Enter`, and that loads a results page. The `key` result then carries a short text acknowledgment together with a `browser_state` block giving the tab's updated URL.